Analytics chat, Claude's Enterprise plan tool for plain-language usage questions, caps user-level results. Any query that lists individual users returns up to 20 users at a time. The cap applies to questions about top spenders, inactive seats, and least active users, such as "Who are our top spenders?" or "Which seats haven't been used in 30 days?"